# How to find out why a Python Agent SDK run ended in an error

When a run ends with an error result message, such as a turn-limit error or an API error, the Claude Code process exits and the Python Agent SDK raises `ResultError` (version 0.2.140 or later). The exception copies the fields of that result message into attributes, so there is no need to parse its text:

- `subtype`, `result`, `terminal_reason` and `session_id`, each a string or `None`
- `api_error_status`, an integer or `None`
- `errors`, a list of strings that is empty when the message reported none
- `data`, the raw result message payload as a dict

Inspect three values in a fixed order.

1. **Start with `data["stop_reason"]`.** The value `"refusal"` marks a declined response. Such a response usually has `subtype` `"success"`, and its `terminal_reason` may be `"completed"` or `"api_error"`, so neither of those fields identifies it.
2. **Move to `terminal_reason`.** When the final request failed, the cause is here, for instance `"api_error"`, while `subtype` reads `"success"`.
3. **Finish with `subtype`.** A limit that you configured, such as `max_turns` or `max_budget_usd`, produces an `error_*` subtype. `"error_max_turns"` is one of them.

```python
def classify(err: ResultError) -> str:
    if err.data.get("stop_reason") == "refusal":
        return "declined"
    if err.terminal_reason == "api_error":
        return f"API error, status {err.api_error_status}"
    if err.subtype == "error_max_turns":
        return "turn limit reached"
    return f"other: {err.terminal_reason} / {err.subtype} / {err.errors}"
```

The last branch reports the raw values for any case that the earlier checks do not name.